Before a code review, a tech lead at a recruiting firm wants a short checklist for making her team's Zoom integration send fewer calls. Zoom's rate limits are per-account, shared by all users and apps, so wasteful code affects everyone on the account.

The rate-limiting guide in the partner-built Zoom plugin, found in Anthropic's knowledge-work-plugins repository, lists five best practices:

1. Cache GET responses, so that recent data is reused.
2. Use webhooks instead of polling, so that Zoom sends events to the app.
3. Use list endpoints with pagination, at one API call per page.
4. Distribute bulk creates across users, to avoid the limit of 100 per day per user.
5. Use QSS for quality data. It pushes Quality of Service telemetry and replaces polling of the Reports API.

She can check the integration against each of the five items in turn.